# Briefing: CrowdStrike Charlotte AI on the Claude Marketplace

**Product.** CrowdStrike® Charlotte AI™ appears on the Claude Marketplace under the label "AI-native Cybersecurity Platform | Powered by Claude." CrowdStrike offers it as its agentic security analyst, and its agentic capabilities extend across the Falcon platform.

**Intended users.** IT admins, threat hunters and security operations center (SOC) teams work with Charlotte AI. It lets them orchestrate response actions across the security stack and automate workflows throughout the security lifecycle.

**Triage claims.** Triage is the sorting of detections by whether they need attention, and automating it is one of the capabilities that the Marketplace listing describes. According to the listing, Charlotte AI is trained on the decisions of elite analysts. It triages detections, filters out false positives and "surfaces only what matters." The listing further states that "Charlotte AI gets smarter with every threat stopped." These statements are the listing's own description of the product.

**Purchasing.** Charlotte AI is available through the Claude Marketplace. One condition matters for budgeting: an organization that already has an Anthropic commitment can apply that commitment to the purchase. The listing page has a "Request to buy" option, and it invites organizations to contact the team to find the right path for them.